A policy writer tells Aisha that Claude refuses every message he sends, and colleagues on the same self-managed seat tier report the same thing. Aisha owns their organization in Claude for Government and wonders whether she can top up the balance herself.

On the **Readiness** page (**Settings > Readiness** in the organization admin portal), an unfinished **Add credits** check matches this symptom. It means that the billing account her organization draws from needs credits. Until the account has them, every message from a user on a self-managed tier is refused. Aisha cannot clear this step, and neither can her tenant administrator, because only Anthropic can add credits. She raises it with Anthropic. A spend cap set too low also causes refusals for users on a self-managed tier, so she looks at the separate spend cap check on the same page as well.